**Deploying a new build of our verdict server tonight. Can I stop Claude's Inference hooks traffic for an hour and have it resume by itself?**

You can stop it, but resuming is manual. On the Inference hooks settings page (Claude Enterprise), switch **Enforce verdicts** off. Within about a minute every check stops and your AI security server receives nothing further. Requests already in flight complete under the old setting, so allow for those before taking the server down.

After the deploy, someone has to turn **Enforce verdicts** on again. Automatic recovery covers only trips of the circuit breaker, the safeguard that halts enforcement after sustained server failures. A pause you chose yourself lasts until you end it, however healthy the server is.